# Troubleshooting: "Workflow validation failed" with Claude Code in GitHub Actions

**Where it appears.** Claude Code integrates with GitHub Actions for CI/CD (continuous integration and continuous delivery). A team using that integration may see this message:

```
Workflow validation failed
```

**Typical setting.** The error typically occurs with reusable workflows, which are GitHub Actions workflows that other workflows call. "Typically" does not mean "always", so the absence of a reusable workflow does not rule the error out. If your Claude Code job does involve one, begin your inspection there.

**Step 1: check the syntax.** Read through the workflow and confirm that its syntax is correct.

**Step 2: check the parameters.** Confirm that every required parameter is passed. With a reusable workflow, this means comparing what the called workflow requires with what the calling workflow supplies.

**Step 3: report the error if it persists.** When the syntax is correct, all required parameters are passed and the message still appears, file an issue at this repository:

```
github.com/anthropics/claude-code-action
```

Include your workflow configuration in the issue.

**Quick reference**

| Question | Answer |
|---|---|
| Which integration is involved? | Claude Code with GitHub Actions, used for CI/CD |
| When is the error most typical? | With reusable workflows |
| What should be verified first? | Workflow syntax and required parameters |
| Where does a persistent error get reported? | github.com/anthropics/claude-code-action |
| What goes into the report? | The workflow configuration |